**HTTP API calls, not MCP or a personal connector**

An admin who wants Claude to work with Linear from channel threads might expect an MCP server or a member's personal claude.ai connector to be involved. Neither describes the Claude Tag setup. Claude reaches Linear by calling Linear's HTTP API, with `api.linear.app` as the allowed website and a Linear API key as the credential. That API connection is what Claude Tag lists as the Linear connector.